**FAQ for budget owners: approving Claude's text editor tool**

The text editor tool is an Anthropic-schema tool that lets Claude view, create and edit text files. These answers cover billing, platforms and data handling.

*Does the tool have its own price list?*
No. It follows the same pricing structure as the other tools used with Claude. You pay the standard input and output token rates of the Claude model that serves the request.

*Does enabling it change the token count?*
Yes. A request that includes version `text_editor_20250728` needs additional input tokens on top of its base tokens. The amount is 974 tokens on Claude 4.7 and later models and on Claude Mythos Preview. On Claude 4.6 and earlier models it is 745 tokens.

*Which platforms carry it?*
Seven do:

1. Claude API
2. Amazon Bedrock
3. Amazon Bedrock (bedrock-runtime)
4. Claude Platform on AWS
5. Claude Models on Google Cloud (Anthropic managed)
6. Claude Models on Google Cloud (Google managed)
7. Microsoft Foundry

*Whose infrastructure carries out the edits?*
Yours. This is a client-side tool, which means that it runs in the developer's environment.

*How is it classed for data handling?*
The applicable endpoint is `/v1/messages` with the `text_editor` tool. Those requests are eligible for HIPAA readiness. They are eligible for zero data retention too, with one qualification: restrictions apply to Covered Models.